An if-else block chooses staging or production credentials in a climbing-gym booking assistant. Now the team is adding a Claude Agent SDK worker and using Claude Code on the same machine, and they expect to wire up sign-in twice more.

One profile covers all of them. A profile is a named configuration file that both the Claude SDK and the `ant` CLI read, and it lets you change environments without editing code. Put the Workload Identity Federation settings, which trade an identity provider's JWT for a short-lived Anthropic token, in `<config_dir>/configs/<profile>.json`.

Claude Code and the Claude Agent SDK resolve the active profile in the same order: `$ANTHROPIC_PROFILE` first, then `<config_dir>/active_config`, then the name `default`. A federation profile therefore authenticates them with no additional setup, and switching environments takes one command:

```bash
ant profile activate staging
```